**Customer-managed encryption keys and the Plugins API**

The Plugins API lets a Claude Enterprise organization inventory its plugins, publish versions, and control who can use them. When the organization uses a customer-managed encryption key (CMEK), that key protects part of every plugin version: the version's files and exactly five of its fields.

| Encrypted with the key | Kind |
| --- | --- |
| The version's files | Content |
| `display_name` | Field |
| `description` | Field |
| `manifest_version` | Field |
| `release_notes` | Field |
| `components` | Field |

This list explains most of what happens when the key becomes unavailable. A request that reads or lists plugins normally still succeeds. The five encrypted fields come back as `null`, and every other field is returned in the usual way. An inventory job can therefore keep enumerating plugins during a key outage, but it receives less information about each one.

The `null` values are not limited to a few records. They can show up on every plugin and every version in a response. For that reason, a `null` `description` or `release_notes` seen during an outage is not evidence that the author left the field empty.

Files behave differently from fields. Downloading a version's archive with `GET /v1/organizations/plugins/{plugin_id}/versions/{version}/content` does not return a reduced result while the key is unavailable. It fails with status `400` and one of two error codes, `cmek_key_disabled` or `cmek_key_network_blocked`.

All of these effects last only as long as the key is unavailable. Once the organization restores the key, the five fields are populated again and archive downloads stop returning the two CMEK errors.